An agency runs customer-support bots for a dozen online shops and keeps each shop's Claude API keys in a separate workspace. To label its logs, the developer maintains a spreadsheet that maps keys to workspaces, and the sheet goes stale whenever someone swaps a key.

The Claude API reports this information on the response itself. The `anthropic-workspace-id` response header, added on August 11, 2026, holds the ID of the workspace that the request's API key or access token resolved to. The ID starts with the prefix `wrkspc_`. Requests that resolve to the organization's default workspace are covered as well.

The developer can read `anthropic-workspace-id` from the response headers and write it into the log line for that call. The logs then show which workspace was behind each response, with no spreadsheet lookup.